Priya leads a small backend team, and she wants her coding assistant to pick up the team's Qodo rules. She also wants a way to administer the review standards themselves. She searches the Claude marketplace for something that covers both jobs.

The plugin that fits is Qodo Standards. Its listing describes it as "Optional Qodo rules discovery and standards administration workflows," and it appears under the Engineering and Code categories. Two skills are included. One, `qodo-get-rules`, handles the discovery side by retrieving and applying relevant coding rules. The other, `qodo-manage-standards`, handles administration by discovering, configuring and managing Qodo Review Standards. Priya's two goals match those two skills, so a single plugin serves both. To get it, she opens the Qodo Standards listing and uses the Add to Claude link.